# A conversation about caching for a research orchestrator

Two engineers are reviewing an agent built on the Claude Messages API with the Python SDK. Its `system` list holds long-lived instructions and shorter-lived task notes:

```python
system=[
    {
        "type": "text",
        "text": "Research procedures: ...",
        "cache_control": {"type": "ephemeral", "ttl": "1h"},
    },
    {
        "type": "text",
        "text": "Notes for the current task: ...",
        "cache_control": {"type": "ephemeral"},
    },
]
```

**Priya:** Why pay extra for a 1-hour lifetime on the procedures?

**Marek:** Follow-up calls can land more than 5 minutes apart, and we care about latency when they do. We also want better rate limit utilization, and cache hits aren't deducted against the rate limit.

**Priya:** Could the notes go first, with their default 5-minute lifetime?

**Marek:** No. Mixing both lifetimes in one request is allowed, but the longer one has to come earlier. Every 5-minute entry follows the 1-hour entry.

**Priya:** How does the API bill the mix?

**Marek:** It finds three token counts. `A` is where the last cache hit falls, or 0 with no hits. `B` is the last 1-hour `cache_control` block past `A`, and it equals `A` when no such block exists. `C` is the final `cache_control` block. We pay cache reads for `A`, 1-hour writes for `B - A`, and 5-minute writes for `C - B`.

**Priya:** Suppose the procedures end at token 20,000 and hit, while new notes end at 23,000.

**Marek:** Then `A` and `B` are both 20,000 and `C` is 23,000: 20,000 read tokens, no 1-hour writes, and 3,000 5-minute write tokens.